**Where an artifact's colors and fonts come from**

The palette, typefaces, and layout of a page that Claude Code publishes are not simply picked from scratch. Before making those choices itself, Claude checks whether the project already has a design system, for example color, font, and spacing values listed in CLAUDE.md or a theme file. This check is part of how Claude Code builds an artifact, its interactive web page on claude.ai. The feature is offered on Pro, Max, Ultra, Team, and Enterprise plans.